An engineering manager at an insurance software firm notices that AI-drafted outage reviews arrive with generic headings and a severity scale her team doesn't use. Her engineers re-paste the house template and wording guide at every incident, when they remember to.

In Claude Cowork, the fix is to create a project from the incidents folder. The project keeps the postmortem template, the severity definitions, and the blameless-language guide attached, so nobody has to supply them again for the next incident. Blameless language describes what the system did and avoids naming who made a mistake. Supplying the template as context is what fixes the formatting: the output drops straight into the team's own sections, its severity scale, and its action-item format. She gathers those three documents in the incidents folder and creates the project from it.